**Which settings-level members carry no fields**

Two of the six settings-level members have an empty nested schema in the reference for Anthropic's Terraform data source for Claude Tag Slack workspaces, while the other four hold identifiers for a channel or workspace. The empty pair is `default` and `slack_default`. This holds whether the setting being traced is the model or the reply mode, since the attributes that report those origins are built the same way. Those attributes are `sources.model` and `sources.reply_mode` in `anthropic_beta_claude_tag_slack_workspace`, part of a provider that is in public beta and may have breaking changes.

```
default  slack_default                      # empty nested schema
slack_channel  slack_grid_channel
slack_parent_channel  slack_workspace       # hold identifiers
```